**Q: I keep seeing CoCounsel Legal mentioned alongside Claude. Is it a separate app, or something I plug into Claude? And what do I get out of it?**

It is something you add to Claude. CoCounsel Legal is a plugin listed in the Claude marketplace on claude.com, where the listing page has an "Add to Claude" button. According to that listing, the plugin delivers comprehensive Westlaw Deep Research reports. The listing also describes how those reports are cited: the citations are inline, meaning they sit within the text of the report, and they are linked, pointing to Westlaw and Practical Law sources. That description of the reports, including the word "comprehensive", is the listing's own claim about the plugin.